A tech lead at an insurance software firm wants to know what written record a troubleshooting session with Claude leaves behind, so that he can share it with his team afterward.

The `/debug` skill in the Engineering plugin, from Anthropic's knowledge-work-plugins GitHub repository, defines a markdown "Debug Report" as its output template:

```markdown
## Debug Report: [Issue Summary]

### Reproduction
- **Expected**: [What should happen]
- **Actual**: [What happens instead]
- **Steps**: [How to reproduce]

### Root Cause
[Explanation of why the bug occurs]

### Fix
[Code changes or configuration fixes needed]

### Prevention
- [Test to add]
- [Guard to put in place]
```

The report has four parts. Reproduction records the expected behavior, the actual behavior and the steps. Root Cause explains why the bug occurs. Fix lists the code changes or configuration fixes needed. Prevention names a test to add and a guard to put in place.